Rafael dispatches many background jobs from the Claude Code agent view and wants them all to start with the same extra folder, settings file, model and permission behavior, without setting each one by hand.

The Claude Code 2.1.143 changelog lists flags for this on `claude agents`. The command accepts `--add-dir`, `--settings`, `--mcp-config` and `--plugin-dir`, and applies them both to the dashboard and to background sessions dispatched from it. It also accepts `--permission-mode`, `--model`, `--effort` and `--dangerously-skip-permissions`, which set defaults for sessions dispatched from the view. Rafael passes the flags he needs once when he launches `claude agents`, and the jobs he sends out from that view pick up the directory, settings, MCP configuration, plugins, model, effort level and permission mode he specified.